A lab manager named Henrik has installed his own add-on for searching the equipment inventory. Then the university's IT group ships an official one, and separately sets up a central link to the same system. Henrik asks the administrator which of the three Claude will favor when they overlap.

In Claude Desktop on third-party (3P), the order is fixed. Managed MCP servers, the connectors that an administrator provides for users, come first. The organization's plugins come next. Whatever users add themselves ranks below both.

So the IT group's managed MCP server takes precedence over its own plugin, and each of those takes precedence over Henrik's addition. One visible case of this ordering concerns names: a plugin that a user uploads doesn't load in places where the organization's plugin of the same name loads.